# Design note: research first, then a script that builds the document

The Resume Generator demo for the Claude Agent SDK (the `resume-generator` directory of `anthropics/claude-agent-sdk-demos`) has to turn a person's name into a Word document. Its design separates that job into a research phase and a production phase.

**Research phase.** The demo begins with `WebSearch`, which it uses to research the named person's professional background on the web. This is the first step of a run, so the material for the resume is collected before any document work starts.

**Production phase.** The resume comes into being through code. The demo generates a JavaScript file whose purpose is to create the resume, and that file relies on the `docx` library, which the demo uses for Word document generation. The demo then executes the script, and running it produces the `.docx` file.

Two artifacts therefore appear during production, and they play different parts:

| Artifact | Role |
|---|---|
| Generated JavaScript file | Intermediate step that builds the resume with the `docx` library |
| `.docx` file | Final deliverable, a professional 1-page resume |

The target for the deliverable is specific in both length and format: one page, delivered as a Word document. A developer who studies this demo sees the Claude Agent SDK applied to a sequence of searching the web, generating a script and executing that script to obtain a file.